**Q: We're on a Claude Team plan with Google Workspace. A colleague warned me that our provisioned emails could drift from our SSO emails and lock people out. Should I go fix our SCIM mapping?**

There is no SCIM mapping to fix on your plan. Team plans don't have SCIM provisioning, so the Google Workspace SSO/SCIM email mismatch doesn't apply to them. That problem arises when SCIM auto-provisioning sends Claude one email address for a person and SAML single sign-on sends another. It affects Claude Enterprise plans and Console organizations that use SCIM provisioning, so your colleague's warning fits those setups rather than yours.